"The tunnel client never connects" is not the first response to an empty log search on a Claude Enterprise MCP tunnel. When the search of the `tunnel-client` log returns no lines in the first seconds, run it again. Follow that troubleshooting case only if there is still no `relay authenticated` line, the message showing that Anthropic accepted the connect token. Research preview tunnels need release 3.0.0 or later. On Docker Compose, repeat this command in the deployment directory:

```bash
docker compose logs tunnel-client | grep -E "relay authenticated|at capacity"
```